**Three named certificate options for a Claude Enterprise MCP tunnel**

"Setup token", "Your own CA", and "Your own server certificate" are the ways to give the tunnel stack's proxy (`mcp-proxy`) a server certificate on Docker Compose. Under "Setup token", the setup component creates both the certificate authority (CA) and the server certificate, and it adds the CA through the tunnel certificate API, which is in beta. Under "Your own CA", you create the CA and setup reads it from `data/own-ca`. Under "Your own server certificate", you issue the certificate and no setup component runs. For either of the last two, first revoke any setup token that the tunnel already has and check the tunnel's CAs.